Timings measured against the Claude API shift with service conditions, which means that a fresh run may not reproduce earlier numbers. Live runs also spend money, roughly $20 in API credits for the whole notebook. A reader of the Claude Cookbook's "Latency Optimization on the Claude API" is therefore advised to execute cells live only to try out different inputs.